The NanoDrop spectrophotometer is one of the instruments whose fields are mapped to the Allotrope Simple Model (ASM) in the field classification guide of the instrument-data-to-allotrope skill (Bio-Research plugin). Sample Name maps to `sample_identifier`. A260 and A280 both map to `absorbance`, with the wavelength included. Concentration maps to `mass_concentration`, the 260/280 ratio maps to `a260_a280_ratio`, and Pathlength maps to `pathlength`.